**Sending an MCP server's prompt to Claude (Python)**

Suppose a Model Context Protocol (MCP) server offers a prompt named `my-prompt` and a Python application wants Claude to respond to it. The application fetches the prompt through its own MCP session, turns every prompt message into the format the Claude API expects, and passes the resulting list as `messages` to `client.beta.messages.create(...)`. The Anthropic SDK function that performs the per-message conversion is `mcp_message`, imported from `anthropic.lib.tools.mcp`.

```python
from anthropic.lib.tools.mcp import mcp_message

# client: AsyncAnthropic(); mcp_client: initialized ClientSession
prompt = await mcp_client.get_prompt(name="my-prompt")
messages = [mcp_message(message) for message in prompt.messages]

response = await client.beta.messages.create(
    model="claude-opus-5-6",
    max_tokens=1024,
    messages=messages,
)
```